The `state` attribute of `anthropic_telemetry_destination`, in the Anthropic Terraform provider, shows whether an OpenTelemetry destination receives deliveries. It is read-only, and Terraform does not change it. When the API has disabled a destination, the way to enable it again is the Console or the API. Running `terraform apply -replace` also results in an enabled destination, with a risk attached: the old destination is deleted first, so export stops if the API refuses the new one.